**Q: A colleague told me that Anthropic's privacy materials only deal with individual consumers, and that nothing addresses the case where Anthropic handles data for a customer. Is that right?**

Your colleague is mistaken. Anthropic describes two situations in which it handles personal data. In the first, the data comes directly from consumers. In the second, Anthropic acts as a processor for its customers.

Both situations are addressed. Anthropic's Privacy Policy, Data Processing Addendum, and Help Center articles, taken together, explain how it handles personal data in the consumer case and in the processor case. Those three are the materials Anthropic names in response to questions about GDPR or related issues.